Three internal tools at a furniture manufacturer share one company login. When Aisha adds an inventory server for AI assistants, she lets it honor any credential from that login, including those handed out for the wiki and the expense tool, because it saves setup time.

The shortcut opens a hole. According to the Model Context Protocol (MCP) authorization specification (2026-07-28), an attacker can gain unauthorized access to an MCP server, or otherwise compromise it, if the server accepts access tokens issued for other resources. An access token is the credential presented with a request, and a token issued for the wiki is one issued for another resource. Aisha changes the inventory MCP server to accept only tokens specifically intended for it, as the specification says it MUST, and to validate each token before processing the request.